**Q: Some of the swaps I want to reprice in TRES Finance sit in a period we've already locked. What happens with those, and what do I have to do?**

You get a warning, and the unlocking is up to you. The `tres-asc845-swap-reprice-skill` in the TRES Finance plugin for Claude Code, which reprices swap legs under ASC 845, tells Claude to warn the user when a subtransaction falls in a locked period. The user must then follow three steps in order:

1. Unlock the period via `deleteLockedPeriod`.
2. Apply the changes.
3. Re-lock the period via `createLockedPeriod`.

Locked periods are also why the skill runs its `setManualFiatValue` mutation on one subtransaction at a time instead of in a batch, since that lets it handle locked-period errors gracefully.